**Q: What do the four options next to each connector in a Claude Enterprise custom role actually do?**

Those dropdowns sit on the role's Connectors tab, which you reach through Organization settings > Roles. "Always allow" makes every tool on the connector available and lets members set their own approval to "Always allow." "Needs approval" also makes every tool available, but members confirm each call. "Blocked" hides the connector from members who have that role. Those three levels cover all of the connector's tools at once. The fourth, "Custom," is for finer control: you set each tool on the connector individually. These settings take effect for members whose role is set to "Custom" and whose group is assigned the role, and they can't go beyond your organization-wide tool policy.